**Output of the debug-zoom-integration skill**

debug-zoom-integration, a skill in the partner-built Zoom plugin for Claude (GitHub repository anthropics/knowledge-work-plugins), specifies what a debugging session for a broken Zoom integration should produce. The output has four parts:

- Most likely failing layer
- Ranked hypotheses
- Short fix plan
- Verification steps

The first item matches the skill's aim of isolating the failing layer before a fix is proposed.